**`/project [id|address|clear] [--save]` in Claude Code**

`/project` sets which claude.ai Project the current Claude Code session's usage reports use. Its syntax is:

```
/project [id|address|clear] [--save]
```

Several conditions apply. You need Claude Code v2.1.345 or later, and feature-flag fetching is required. The command is available on Enterprise plans, and whether you have it there depends on your organization's data and compliance setup.